A property management app ends each repair job by notifying the tenant. The developer passes `get_order_info`, `send_email` and `create_invoice` to the Claude Messages API, and has written a retry loop for replies that pick the wrong function or just return text.

On a model that accepts forced tool use, such as Claude Opus 5, the loop can be replaced by naming the tool in `tool_choice`. In the Python SDK:

```python
tool_choice={"type": "tool", "name": "send_email"}
```

With this value, `send_email` is the only permitted outcome. Calling `get_order_info` or `create_invoice` is ruled out, and so is replying with no call.

This type returns a 400 error on Claude Fable 5.2 and 5.1, Mythos 5.2 and 5.1, Opus 5.6 and 5.5, and Sonnet 5.6 and 5.5. On the remaining models it also returns an error when combined with manual extended thinking (`thinking: {type: "enabled"}`).